Three scopes make up everything the Claude Console requests from Google in Claude Models on Google Cloud (Anthropic managed): `https://www.googleapis.com/auth/claude.api`, `openid`, and `email`, whose other spelling is `https://www.googleapis.com/auth/userinfo.email`. A Google administrator who wants the app confined to that set specifies each one, leaving none out. In the Google Admin console's **Access to Google data** step, the option that takes such a list is **Specific Google data**.